A 403 error greets the first test call from a trivia-night question generator. The developer uses Claude Models on Google Cloud (Google managed), has set the model ID to `claude-opus-5-6`, and spends an hour rereading the request body for a typo.

The missing piece is a setting rather than a parameter. On the Google managed offering, requests to Claude Opus 5.6 return a 403 error until data sharing is turned on. Projects approved to use the model with zero data retention (ZDR) are exempt from this step.

The trivia project has no such approval, so the developer turns on data sharing and retries. The status code differs from the Claude API, where a request that misses Claude Opus 5.6's 30-day data retention requirement returns a 400 error.